**`usage.speed` and its limit in streams**

`usage.speed` reports the speed that a Claude API request ran at, including when fallback sent a refused request to another model. Streaming narrows what it can tell you. The field holds on to the value from the stream's first event, so if a fallback model takes over later in the stream, `usage.speed` does not change to match. No other field reveals that later model's speed.